Two files belong to the skill that a chess-coaching app publishes through the Anthropic Terraform provider (in beta). In Terraform's state, the developer can read every word of one and finds only a hash for the other.

The difference is how each `file` block of the `anthropic_skill` resource supplies its file. A block sets `path` and exactly one of `source`, the path of a file on disk, or `content`, text written in the configuration:

```hcl
file {
  path   = "chess-coach/SKILL.md"
  source = "skills/chess-coach/SKILL.md"
}

file {
  path    = "chess-coach/openings.md"
  content = "Teach the Italian Game first."
}
```

For the first block, state stores only the file's hash. For the second, it stores the text itself, in plain text. To keep the openings guide out of state, the developer saves it to disk and switches that block to `source`, which also accepts binary files.